`budget_tokens` sets a target for Claude's thinking and does not act as a cap. It is the budget field of extended thinking, the deprecated Messages API mode for earlier models such as Claude Opus 4.5 and Claude Haiku 4.5. Given a budget of 16,000, the model can finish reasoning far below that number and move on to its answer. The one hard limit on the request is `max_tokens`.